**Sticky routing: three exclusions**

Sticky routing sends a conversation's later requests straight to the fallback model that answered, as part of server-side fallback (Claude API, beta). Three kinds of requests go without it:

- Requests under zero data retention (ZDR), because nothing is recorded for them.
- Requests with customer-managed encryption keys, for the same reason.
- Requests that continue a message thread, which never start it and never use it.